**Seeing each rule's outcome for one email address**

Routing rules in Claude for Government are evaluated from top to bottom and the first match wins, so a rule-by-rule view shows why a person matches one rule ahead of another. Tenant administrators get that view from **Preview routing** on the Identity and access page. Its output is an ordered list of rules, each with its outcome for the address entered. Outcomes appear for sign-in, and they appear for directory provisioning as well once SCIM, the connection through which the directory creates and updates users, is in place.